**The `oauth`, `oauth-client-credentials`, and `scoped-tools` examples**

`oauth`, `oauth-client-credentials`, and `scoped-tools` are authorization examples in the MCP TypeScript SDK repository (modelcontextprotocol/typescript-sdk), each a runnable server and client pair under `examples/`. The `oauth` example adds OAuth login with the authorization code flow. The `oauth-client-credentials` example accepts machine-to-machine OAuth using client credentials. The third, `scoped-tools`, requires different scopes for different tools. They are linked from the Node/TypeScript SDK v2 guide of Anthropic's mcp-builder skill.